**Q: How many requests need to share a prefix before Claude prompt caching pays for itself?**

It depends on the TTL (the cache entry's lifetime) and on the model's read price. Here is the math for a model whose cache reads cost about 0.1× base input.

With the 5-minute TTL, two requests suffice: one write at 1.25× plus one read at 0.1× totals 1.35×, against 2× uncached. The 1-hour TTL takes at least three: a 2× write plus two reads at 0.2× combined totals 2.2×, against 3× uncached.

Read prices vary by model, and the figures move proportionally. Redo the sums with 0.05× for Claude Opus 5.6, Opus 5.5, Sonnet 5.6 and Sonnet 5.5, or 0.025× for Claude Fable 5.2, Mythos 5.2, Fable 5.1 and Mythos 5.1.